**Claude apps gateway: developer laptops are untrusted**

Claude apps gateway sits inside your network perimeter, yet it doesn't treat individual developer laptops as trusted. Developers hold short-lived JWTs (JSON Web Tokens) instead of raw upstream keys. The leg between the Claude Code CLI and the gateway uses the RFC 8628 device grant. The gateway's authorization-code exchange with your identity provider (IdP) runs Proof Key for Code Exchange (PKCE) in the default configuration, so an intercepted IdP authorization code is useless.